**Printing only some fields of a Claude API list**

To trim each agent in a listing down to three fields, write a GJSON path that describes a single agent, because the `ant` CLI applies the path item by item and not to the surrounding envelope. The goal is output like this:

```jsonl
{"id": "agent_011CYixHhtUP...", "name": "Coding Assistant", "model": "claude-opus-5-6"}
```

The flag that takes the path and reshapes the response is `--transform`, used here on the beta agents resource:

```bash
ant beta:agents list --transform "{id,name,model}" --format jsonl
```